**I build an ID-to-name map from List Workspaces, which returns every workspace. So why does one lookup keep failing on my analytics rows?**

List Workspaces doesn't return all of them by default. It leaves out a Claude Console organization's default workspace unless you pass `include_default=true`. The Usage and Cost Analytics API (beta) reports the default workspace under its real `wrkspc_` ID, so its rows can carry an ID that your map lacks. Add the parameter when you build the map. For a single unfamiliar `workspace_id`, pass it to Get Workspace: if the response has `"name": "Default"`, it is the default workspace.